To cut costs, Dmitri changed his coding agent to remove unused tool definitions after every turn and add new ones as the model found them. The prompts got shorter, but the token spend went up.

He has hit a known tension between prompt caching and progressive discovery, the Model Context Protocol (MCP) host pattern of loading tool definitions only when needed. Most model providers cache the prompt prefix, and that prefix includes the `tools` array. Adding or removing a tool definition in the middle of a conversation invalidates the cache. The resulting cache miss can cost more tokens than the removed definitions were taking up.

So trimming the array each turn can work against the saving he wanted. An MCP host should keep the cached `tools` array stable during a conversation, and Dmitri should check his provider's caching documentation for how its cache behaves.